A developer has built a small helper so her team writes cleaner code, and she wonders whether something that modest could ever matter to the rest of the company. Block's codename goose began that way. According to Anthropic's case study, Block first created goose as an AI coding assistant and then realized its potential extended far beyond software development. Bradley Axen, Block's Principal Data and Machine Learning Engineer, said it "started as a simple tool to help my team write better code" and "began as a basic feedback loop." It later became Block's open source AI agent, deployed internally with Claude in Databricks. Axen said 90% of his lines of code were written by goose, and he gave two reasons: he wants to use the tools he builds, and the tool had become that effective.